# Decision Guide: Where a Zoom Windows SDK App Processes Messages, and With Which Loop

The Zoom plugin for Claude, a partner-built plugin in Anthropic's knowledge-work-plugins repository, has a guide on the Windows message loop, the code that retrieves and dispatches Windows messages so that Zoom Windows SDK callbacks can run.

**Has the app just called `authService->SDKAuth(authContext)`?** It must process messages until it is authenticated.

**Has it called `meetingService->Join(joinParam)`?** It must process messages while the meeting status is not yet in-meeting.

**Is it waiting for a callback of any kind?** The obligation holds for `onAuthenticationReturn()`, `onMeetingStatusChanged()`, `onRawDataFrameReceived()` and every other SDK callback.

**Is it in the main application loop?** Processing must be continuous, and the guide shows two forms.

The blocking form loops on `while (GetMessage(&msg, nullptr, 0, 0))`, breaks on `WM_QUIT`, otherwise calls `TranslateMessage(&msg)` and `DispatchMessage(&msg)`, and calls `CleanUPSDK()` once the loop has ended.

The hybrid form, which the guide labels its own solution, pairs non-blocking `PeekMessage` processing with custom exit conditions and leaves room for other work on each pass:

```cpp
while (!g_exit) {
    MSG msg;
    while (PeekMessage(&msg, NULL, 0, 0, PM_REMOVE)) {
        if (msg.message == WM_QUIT) {
            g_exit = true;
            break;
        }
        TranslateMessage(&msg);
        DispatchMessage(&msg);
    }

    // Do other work here
    ProcessVideoFrames();

    std::this_thread::sleep_for(std::chrono::milliseconds(100));
}
```

The hybrid approach uses the same non-blocking style for the authentication wait, under the condition `while (!g_authenticated && !g_exit)`.